When a long agent task divides into phases, and each one can record its progress in a summary before the next begins, the full message history of finished phases does not have to be carried forward. That structure makes the workflow ideal for SDK-based context compaction, as the November 24, 2025 Claude Cookbook tutorial notes. The Claude Agent Python SDK offers the feature through `compaction_control`, which replaces history with a summary at a token threshold. It is aimed at older models or cheaper summarizers; Opus 4.6 has server-side compaction as the recommended route.